`clip()` is a Python helper in the Claude Cookbook scheduled repository reviewer (Claude Agent SDK) that prepares free-text findings for logging. It replaces unprintable characters with spaces, collapses whitespace, and truncates text longer than 400 characters, appending "..." to mark the cut. Each field then sits on one bounded log line that other tools can grep.

```python
from typing import Any

TEXT_LOG_CHARS = 400

def clip(text: Any) -> str:
    printable = "".join(char if char.isprintable() else " " for char in str(text))
    flat = " ".join(printable.split())
    return flat if len(flat) <= TEXT_LOG_CHARS else flat[:TEXT_LOG_CHARS] + "..."
```